**Giving one part of a repository its own approval rules**

When code under `services/billing/` needs approval rules of its own, the root policy file can stay in place and a second file can hold them. Its patterns are relative to the directory: `api/**` written there reaches `services/billing/api/`. Reusable values that policy files higher up define under `locals` reach down and are available to it. Claude Approvals supports this through a directory-level policy file, here `services/billing/.claude/approvals.yml`.